# Decision guide: which part of Get Skill Usage answers the question?

Get Skill Usage is a Claude API endpoint reached by a GET request to `https://api.anthropic.com/v1/organizations/analytics/skills`. It serves organizations on a Claude Enterprise plan through a key with the `read:analytics` scope. Some questions are answered by nested fields in a row, while others need a `group_by[]` parameter.

| Question | Where to look |
|---|---|
| In how many chat conversations was a skill used? | `chat_metrics`, field `distinct_conversation_skill_used_count` |
| In how many Claude Code sessions? | `claude_code_metrics`, field `distinct_session_skill_used_count` |
| In how many Cowork sessions? | `cowork_metrics`, field `distinct_session_skill_used_count` |
| Which Office product uses it? | `office_metrics`, under `excel`, `outlook`, `powerpoint` or `word`, each with `distinct_session_skill_used_count` |
| Which members use it? | Send `group_by[]=user_id` and read `user_id` |
| Which RBAC (role-based access control) groups use it? | Send `group_by[]=rbac_group_id` and read `rbac_group_id` |
| Which product produced a row? | Send `group_by[]=product` and read `product` |

The last three questions depend on the request, because `user_id`, `rbac_group_id` and `product` are present only when the request grouped by them. Group rows gain a readable `rbac_group_name` when name resolution is available. Any other grouping dimension returns 400.

```bash
curl -G https://api.anthropic.com/v1/organizations/analytics/skills \
    --data-urlencode 'group_by[]=rbac_group_id' \
    -H 'anthropic-version: 2026-10-21' \
    -H "Authorization: Bearer $ANTHROPIC_API_KEY"
```

Two cautions affect the arithmetic. Chat counts conversations while Claude Code, Cowork and the Office products count sessions, so the units differ. Grouping by `rbac_group_id` attributes a user to every group held at any point during each covered UTC day, so grouped rows can sum above organization-level totals.